Listing the same network twice in a write to a Claude organization's IP allowlist (Admin API, beta) returns 400 `ip_allowlist_duplicate_range`. Adding a range wider than allowed returns 400 `ip_allowlist_range_too_broad` and is fixed by splitting it; in both cases `error.details.ip_range` names the culprit. Growing past the list size limit yields `ip_allowlist_too_many_ranges`, so remove or merge entries. Too many changes at once yields `ip_allowlist_too_many_changes`, so spread them across requests. An unserved organization type, such as one that left Claude Enterprise, gets `organization_type_not_supported`.